**Five mistaken assumptions about the Claude SDK and CLI releases for API version `2026-10-21`**

*"Every `Type` property in the C# SDK became an enum."* Union classes changed in v13, meaning classes that hold one of several variants. Their discriminator went from `JsonElement` to `ApiEnum<string, T>`, including where it is called `Name` or `Command`, as in `BetaMemoryTool20250818Command.Command`. A variant class keeps the old type, so `TextBlock.Type` is a `JsonElement` as before.

*"Temperature still applies through `IChatClient`."* The adapters that `AsIChatClient()` returns in C# SDK v13 disregard `ChatOptions.Temperature`, `ChatOptions.TopK` and `ChatOptions.TopP`.

*"A Java getter with the same name has the same return type."* In Java SDK v3, `filename()` and `mimeType()` on `McpResourceFile`, `detail()` on `CredentialSource` and `body()` on `HttpRequest` are named as in v2, yet they return an `Optional` in place of a value that could be `null`. `RequestOptions` changed names too: `getTimeout()` became `timeout()`, alongside `responseValidation()`, `followRedirects()`, `fallbackState()` and `openTelemetry()`, all returning an `Optional`.

*"The key and the request body can share one pipe."* In `ant` CLI 2.0.0, `--api-key-stdin` and `--auth-token-stdin` take all of standard input, so the body comes from flags:

```bash
op read op://vault/anthropic/api-key | ant --api-key-stdin models list
```

The alternatives are `ANTHROPIC_API_KEY` or `ant auth login` for a key, and `ANTHROPIC_AUTH_TOKEN` for a token.

*"PHP can no longer serve a gateway token and an API key together."* It can in PHP SDK v1, though not as two constructor arguments. The token goes in `authToken`, and a middleware adds `X-Api-Key` without calling `withoutHeader`. The gateway must drop its `Authorization` header before forwarding, since the Claude API expects a single credential on each request.